**Q: I thought my custom status line had its row all to itself, but Claude Code messages keep appearing next to it. Bug?**

That is expected behavior, and it depends on the rendering mode. Outside fullscreen rendering, Claude Code shows notifications on the same row as your custom status line, the bar that displays your script's output. System notifications like auto-updates sit on the right side of that row, and a notification that doesn't fit beside your status line moves to a row below. Fullscreen rendering differs: there, Claude Code gives notifications a row of their own, so they don't share the status line's row.